A technical writer is preparing an internal guide to the Terraform code his team uses for its Anthropic organization. One lookup tells whether the Compliance API is on, and he has drafted a line calling its result a plain true-or-false value. Before publishing, he checks how the result is actually shaped.

His draft needs a correction. In the `anthropic_compliance_settings` data source of the Anthropic Terraform provider (currently in public beta), the answer lives in the `state` attribute, which contains two read-only nested attributes, `enabled` and `disabled`. Their full paths are `state.enabled` and `state.disabled`. Each is documented with the type Attributes, the label for a value with its own nested schema, and neither is documented as a boolean. The nested schemas for `state.enabled` and `state.disabled` list no fields, so his guide can name both attributes and has no further fields to describe beneath them.